Ben worries about two mistakes in his territory work: an account figure nobody can trace, and a deal size slipping into a customer handout. A Claude project lets him set standing instructions that every chat started in it follows. He copies this example into the project's instructions and changes the details to match his team:

```
State a fact or figure about an account only if it is in a project file, my email, or the CRM, and put the source and its date beside it. Mark anything else as unconfirmed.
Keep internal numbers such as pipeline coverage, deal size, forecast category, and discount limits out of anything a customer could read. Don't send or update anything without asking me first.
```

The first paragraph tells Claude to source and date each account fact. The second tells it to withhold internal numbers from customer-facing material and to ask before sending or updating.